**How do I get several test cases into the Anthropic Evaluation tool? Do I organize them in a spreadsheet first?**

**Answer:** Going by a reference answer in the evaluation set of the Claude Cookbook's "Retrieval augmented generation" guide (July 2, 2024), you click the 'Add Test Case' button and fill in values for the variables in your prompt.

The spreadsheet idea came up in that guide's recorded run. Claude 3 Haiku answered this question with theoretical steps such as organizing test cases in spreadsheets or JSON files, and the judge, Claude 3.5 Sonnet, marked it incorrect. The judge noted that those steps weren't in the reference answer and might not be accurate, and that the button and the variable values were the critical missing information.